`openTelemetry.tracerProvider` hands an OpenTelemetry tracer provider straight to an Anthropic TypeScript SDK client at construction. Its value is a provider instance, for example a `TracerProvider` from `@opentelemetry/sdk-trace` configured with span processors. The key is written inside the `openTelemetry` object of the constructor options, where it can appear together with `traces`.

```typescript
import Anthropic from "@anthropic-ai/sdk";
import { ConsoleSpanExporter, SimpleSpanProcessor, TracerProvider } from "@opentelemetry/sdk-trace";

const provider = new TracerProvider({
  spanProcessors: [new SimpleSpanProcessor({ exporter: new ConsoleSpanExporter() })],
});
const client = new Anthropic({ openTelemetry: { tracerProvider: provider } });
```